**`reference_id` in Inference hooks**

`reference_id` is the AI security server's own identifier for one evaluation. That server is the HTTPS service that returns allow or deny verdicts for Inference hooks, which only Claude Enterprise organizations can use. The value is a string or null, at most 50 characters long, drawn from `[A-Za-z0-9._:/-]`. Anthropic records it on the denial's `inference_hooks_request_denied` compliance activity and never shows it to the end user. Keep it opaque, free of request content and personal data.

```json
{
  "action": "deny",
  "reference_id": "scan_01HXPT4R9V"
}
```